Once you have created a workflow file such as `.github/workflows/claude.yml` that sends Claude Code GitHub Actions through Amazon Bedrock, Google Cloud's Agent Platform, or Microsoft Foundry, you need to confirm that the integration works. Post an issue comment or pull request comment that triggers the workflow, and follow the resulting run under the Actions tab of the repository. The text to include in that comment is the mention `@claude`.